**Toggling or rate-limiting a Sentry DSN**

Switching a Sentry client key on or off, or changing its rate limit, takes a PUT whose body is `{"isActive":bool,"rateLimit":{"count","window"}}`. A DSN is a project's client key, and each one exposes `dsn.public`, `dsn.secret` and `rateLimit`. According to the sentry-api skill in Anthropic's claude-tag-plugins repository, the keys are listed under the project's `keys/` path, and the update goes to one key by its ID:

```
GET /api/0/projects/{org}/{project}/keys/
PUT /api/0/projects/{org}/{project}/keys/{key_id}/
```